# Who printed this message, and where is the detail?

Most Claude Code runtime errors and their recovery commands apply across the CLI, the Desktop app and cloud sessions, because all three wrap the same Claude Code CLI. One category is the exception. *Wrapper and IDE errors* are printed by the program that launches Claude Code, not by Claude Code itself. Members of this category include:

- `Claude Code process exited with code N`
- `Subprocess initialization did not complete within 60000ms`
- `Claude Code didn't finish starting in time`
- `The connection to Claude Code ended before this message completed`

When one of these appears, the text is the launching program's report about Claude Code.

Logs are a second place to look, and which log depends on the setting. In VS Code, the command **Claude Code: Show Logs**, run from the Command Palette, is the tool for dictation failures. After `Dictation error: Couldn't connect to the speech service`, `Dictation error: The speech service refused the connection` or `Dictation error: The connection to the speech service was lost`, search those logs for the term `Speech-to-text`.

A self-hosted runner has a log of its own. The message `This folder is not trusted, so` appears there, and the subjects to study for it are MCP servers and the `--trust-workspace` flag.

Finally, some messages are best traced through a named control. For `Not using the self-hosted runner's model access`, the relevant ones are the `--nested-model-access` flag and the `allowNestedModelAccessUnderForceLogin` setting.